**Does Zoom's `meeting:master` also take care of registration, polls and surveys? I believe it does, but I'd like to confirm.**

It does. `meeting:master` is the Zoom classic OAuth scope for viewing and managing a sub account's user meetings, and the Zoom plugin's reference in anthropics/knowledge-work-plugins lists APIs for all three areas:

- **Registrants:** add, get, list and delete registrants, update a registrant's status, perform batch registration, and list and update registration questions.
- **Polls:** create, get, list, update and delete meeting polls, and perform batch poll creation.
- **Surveys:** get, update and delete a meeting survey.

The survey group is the smallest, with those three operations only.